To look through ClickHouse Cloud organizations, services, databases and table schemas by talking with Claude, a user needs a link between Claude and those databases. That link is what the ClickHouse plugin for Claude Code offers. Its marketplace listing says it connects Claude to the user's ClickHouse Cloud databases and that all of this browsing is done through natural conversation.